A team's internal engineering bot answers questions from runbooks written in Markdown and from incident logs exported as CSV. The developer is about to write a script that renders all of them into PDFs, assuming that files ending in .md or .csv can't be uploaded as documents for Claude.

The script is unnecessary. Files that are already plain text, such as .csv and .md files, can be uploaded with an explicit `text/plain` content type. The developer sets that content type on upload to the Files API, then references the returned `id` as `file_id` in a Messages API `document` block.

With `"citations": {"enabled": true}` on that block, the Claude API citations feature ties answers to passages in the file. Formats such as .docx and .xlsx are a different case: the `document` block doesn't support them, so they need conversion to plain text.